**Upgrading to the Claude 5 generation. Do only the newest point releases handle structured outputs, or do the earlier 5-series models too?**

Support isn't limited to the newest ones. Structured outputs, the stable feature for schema-matching JSON responses, works with these 5-series model IDs:

- **Fable:** `claude-fable-5-2`, `claude-fable-5-1`, `claude-fable-5`
- **Mythos:** `claude-mythos-5-2`, `claude-mythos-5-1`, `claude-mythos-5`
- **Opus:** `claude-opus-5-6`, `claude-opus-5-5`, `claude-opus-5`
- **Sonnet:** `claude-sonnet-5-6`, `claude-sonnet-5-5`, `claude-sonnet-5`
- **Haiku:** `claude-haiku-5-5`

That makes thirteen models, three in each family except Haiku, which has one. `claude-mythos-preview` supports structured outputs as well, although its ID carries no version number.